Franchise owners of a bakery chain get correct proofing times from their assistant, which runs on `claude-opus-5-6`, yet no reply says which recipe card it used. The developer sends every card with a link and a heading and can't see what is missing.

The cards travel as `search_result` blocks on the Claude Messages API, and citations for these blocks are opt-in. The optional `citations` object has a boolean `enabled` field, and citations are disabled by default. Each block needs it switched on:

```json
{
  "type": "search_result",
  "source": "https://recipes.example.com/sourdough",
  "title": "Sourdough Recipe Card",
  "content": [{ "type": "text", "text": "Proof the shaped loaf overnight." }],
  "citations": { "enabled": true }
}
```

One rule covers the whole request: all search results in it must use the same setting. The developer can't enable citations on the sourdough card and leave them disabled on the baguette card sent alongside it.